**Q: Most of my drafts are written in Markdown. I have a feeling that Claude's Sanity connector only takes JSON for creating and editing documents. Is that so?**

It isn't limited to JSON. The Sanity connector in the Claude marketplace has its document creation tools and its document editing tools in two variants each, one for JSON and one for Markdown. For creation, the pair is `create_documents_from_json` and `create_documents_from_markdown`. For editing, the tool names use the word "patch", and the pair is `patch_document_from_json` and `patch_document_from_markdown`. Note the spelling if you refer to them by name: the creation tools use the plural `documents`, while the patch tools use the singular `document`.